Across 1,845 scored attempts, one two-model configuration reached 90.1% for $2.92 USD per attempt on Anthropic's internal agentic-coding benchmark. The baseline, Claude Opus 5.5 alone at its default `medium` effort, reached 86.6% for $0.84 USD. The difference works out to 3.5 points for about 3.5 times the money. Run five times per task on September 19 to 20, 2026, the configuration was a Claude Opus 5.5 executor (the working model) at `high`, advised by Claude Fable 5.1.